The Garvan Institute of Medical Research in Australia adopted Claude institute-wide, according to Anthropic's customer Q&A "How the Garvan Institute is changing the way it does science with Claude." The adoption covered research, operations and administration. The same Q&A reported that more than 20 of Garvan's software engineers and data scientists were actively using agentic development tools.